**I assumed `/asana-setup` would have Claude run the add-server command for me. It does that automatically, doesn't it?**

No. The `/asana-setup` command in the Asana plugin (anthropics/claude-plugins-official repository) explicitly tells Claude not to run `claude mcp add` itself. Claude prints the command, and you run it in your own terminal.

The reason is the `--client-secret` flag. It asks for the Client Secret of your Asana OAuth app at a hidden TTY prompt, and that kind of prompt needs a real terminal. So the work of connecting Claude Code to Asana's V2 MCP server is divided: Claude lays out the steps, and you execute `claude mcp add` and paste the secret yourself.